A logistics company is building a release pipeline that gives its warehouse team a new shipment-tracking workflow in Slack. The engineer already knows the workflow's ID and wants the pipeline's credential to carry the fewest permissions that can make the change.

The fit is the Claude Tag API, in beta for Claude Enterprise organizations only. The workflow is a plugin, and it goes into a Claude Tag Bundle, which gives Claude tools in the Slack channels and workspaces it's attached to. An Enterprise Admin API key needs just `write:claude_tag` for the add itself. An update replaces the whole list, so the pipeline should send the full list from a fresh read, and that read takes `read:claude_tag`. In Python, with the key in `ANTHROPIC_API_KEY`:

```python
client = anthropic.Anthropic()

result = client.beta.organization.claude_tag.bundles.plugins.update(
    "capp_011CZkZjLP1cWxj5EtMmdgbq",
    plugin_ids=["plugin_01Hq3vX8kZcN2mB7pR4tY9wL", "plugin_01Mr2wP7sU3aJ8vX5cY6nS9t"],
)
```